Once a month, Ingrid audits a large monorepo by asking Claude Code to launch many helpers, one per package, and then to combine their findings. Directing them by hand takes an afternoon, and she would like to rerun the whole arrangement with one command.

A dynamic workflow does that. It is a script that the runtime executes to spawn and coordinate many subagents, the helpers that each run in their own context window. Every `.js` file in `.claude/workflows/` is one such workflow. The files load at startup when workflows are on, and each saved workflow runs as a `/<name>` command.

To add hers, Ingrid has Claude write the workflow, then runs `/workflows` in the session and saves it to `.claude/workflows/`. As long as workflows are on, next month's audit starts from its slash command.